**`$.command.register` throws on built-in names in Claude Code**

`$.command.register` in a Claude Code mod throws when the requested name belongs to a built-in command, with a message such as `"/focus" refused: it is the built-in /focus`. Claude Code skips a hook that throws, so the remainder of the `session.start` hook doesn't run either. Type `/` in a session to see the names in use, and choose one that no built-in has. To protect the other setup code, register commands last in the hook or wrap the call in `try` and `catch`, as in this JavaScript:

```javascript
on('session.start', async ($, e, next) => {
  try {
    await $.command.register({ name: 'standup', description: 'Summarize what changed today' })
  } catch (error) {
    // The rest of the hook still runs
  }
  return next(e)
})
```